**A three-hour program on AI-fluent research**

A scientist who has about 3 hours and wants structured training in an AI-fluent approach to research can find it on Claude Academy. The material is divided into 40 lessons. Anyone hoping for a credential should know that no completion badge is awarded at the end. This program, which is in beta, is called AI Fluency for Scientists (beta).